On Amazon Bedrock, the right Claude Haiku 5.5 model ID depends on which endpoint the code calls. Code on `bedrock-mantle` that sent `anthropic.claude-haiku-4-5` for Claude Haiku 4.5 now sends `anthropic.claude-haiku-5-5`. Code on `bedrock-runtime` that sent `global.anthropic.claude-haiku-4-5-20251001-v1:0` drops the date and version ending and sends `global.anthropic.claude-haiku-5-5`. Teams that use a regional prefix on `bedrock-runtime` can keep doing so, since both models accept regional prefixes where `global.` would otherwise appear.